**How Blank Metal Keeps Pace with Claude Releases**

Blank Metal is an AI-native engineering firm, founded in 2025 with a team of 30, that helps enterprises take AI from pilot to production. In a Claude customer Q&A, Anthropic asked Chief Revenue Officer Elli Rader how a small team keeps up with Claude updates. Rader's answer had three parts.

The first is a continuous learning routine. Rader said Claude updates were coming "almost weekly," and that the firm is constantly learning what is new and rolling it into two places: the training it delivers and the builds it produces.

Testing is the second part. The team works hard to test almost all of what is new on Shippy, the firm's internal platform. Shippy is itself powered by Claude, and Rader credited it with stretching the firm's capacity: "Powered by Claude, Shippy lets us take on work that would normally be well beyond a team our size."

The third part is a distinction that the firm applies to Claude's capabilities. By Rader's account, Blank Metal pays particular attention to what comes off the shelf from Claude and digs deep into what needs deep customization. That distinction shapes its client work. One goal is to help clients effectively use what they can without having to build and maintain a lot themselves. The other applies when off-the-shelf capability is not enough, and it is to help clients build tools and products that are hyper-specific to their unique needs.